Delegation, Description, Discernment, and Diligence together make up the 4D framework, an approach to working with AI in a way that is effective, efficient, ethical, and safe. A learner who wants to study this framework on Claude Academy should open the AI Fluency collection and choose "AI Fluency: Framework and foundations", one of its three starting points.